# Design note: validation feedback in a Claude Tag settings tool

**Context.** An internal tool lets administrators edit and remove Slack channels through the Claude Tag API (beta, Claude Enterprise organizations only). This note decides how the tool reports settings and channel errors, which it identifies by `error.details.error_code`.

**Decision 1: match the code first, then the status.** Settings and channel errors have status `400`, apart from `environment_not_found`, which has `404`. Access errors have `403`. A code that the tool doesn't recognize and that isn't documented is treated according to its HTTP status.

**Decision 2: attach environment errors to the environment field.** Three codes concern `settings.environment_id`:

| Code | Meaning | What the tool says |
| --- | --- | --- |
| `environment_not_found` | No environment or runner pool with that ID is usable by the organization here. | Correct this setting. The ID in the path isn't the problem. |
| `environment_archived` | The named environment is archived. | Choose an active environment. |
| `runner_pool_restricted` | The request would move onto or off a restricted runner pool. | Ask an organization owner to make the change in claude.ai. |

The last code has two messages. One covers choosing a restricted pool, and the other covers leaving one:

```text
settings.environment_id: this place runs on a restricted runner pool, which an organization owner changes in claude.ai
```

The tool explains that "place" in API messages stands for a channel or workspace.

**Decision 3: offer a two-step removal.** When a removal fails with `slack_channel_enabled`, Claude is on in the channel through its own setting or one that it inherits. The tool offers to set `enabled` to false on that channel and then to repeat the removal.